The ux-copy skill, part of Anthropic's Design plugin, gives three rules for a call to action (CTA). First, start with a verb, as in "Start free trial", "Save changes" or "Download report". Second, be specific: the skill prefers "Create account" to "Submit". Third, match the outcome to the label, so that what happens is what the wording said would happen.